**`status` on a late result and leftover in-progress words**

A late result is an additional `tool_result` that an application sends for an async call on the Claude Messages API, and the API tells Claude that result's `status`. This is why merging is safe for a progress update after a response is left out of `messages`. When the update's output is combined with a newer result, words such as "so far" can stay in the block. A call's first running result is treated differently: when the call finishes, the final result alone replaces it.